An early spike in respiratory infections, seen in February 2026, was traced by a health team to unusually warm, dusty harmattan winds arriving ahead of the usual seasonal peaks. Catching it fed into decisions about staffing and supplies. The team spotted the surge by comparing trends over several months, a capability of the dashboards that the International Rescue Committee built with Claude.